When a pull request to the Anthropic SDK for Java adds a public name, parameter or option and its description never lists the addition, a reviewer marks the omission as Important. The same level applies when a change breaks one of the rules in the repository's `CLAUDE.md`, and in that case the report has to quote the rule that was broken. These instructions come from the REVIEW.md file of anthropics/anthropic-sdk-java.